**The "Expense Approval Required" message in zoom-erp-chatbot-sample**

"Expense Approval Required" is the head text of the approval request sent by zoom-erp-chatbot-sample, Zoom's Team Chat sample for Enterprise Resource Planning integration. Its body has a `fields` block filled from `expenseFields` and an `actions` block with two buttons. "Approve" uses the style "Primary", "Reject" uses the style "Danger", and each button's value includes the expense ID. The Zoom plugin's Team Chat samples reference prints the message like this:

```javascript
{
  "head": { "text": "Expense Approval Required" },
  "body": [
    { "type": "fields", "items": expenseFields },
    {
      "type": "actions",
      "items": [
        { "text": "Approve", "value": `approve_${expenseId}`, "style": "Primary" },
        { "text": "Reject", "value": `reject_${expenseId}`, "style": "Danger" }
      ]
    }
  ]
}
```